**My IT admin copied my Claude Desktop data to a new laptop. Why are my connectors and provider login not working?**

A copy of Claude Desktop on third-party (3P) data brings your chats, projects and settings across, but you still restore some access yourself. On the new device, sign in to the inference provider if the app asks you to. Reconnect each connector one by one. If you had saved your provider API key in the in-app configuration window on the old device, enter that key again as well. The key step applies only when the key was saved in that window, and the provider sign-in applies only when the app prompts for it.